To see what is available, a user might ask Claude "What data do I have access to, and which metrics are defined for finance?" To query governed business data, the prompt could be "How did Q3 net revenue track against plan in EMEA?" Tracing where an answer came from might start with "Which definition of net revenue was used, and what data did it come from?" These three prompts are among the examples in the marketplace listing for the WisdomAI plugin.